A freelance developer named Tomás is scoping an Android app for a fitness studio's live classes. The client's list includes showing who has come and gone, camera and microphone controls, sharing, and messages between attendees. Before quoting, he wants to check whether one reference covers all of it.

The Android Video SDK skill in the Zoom plugin, a partner-built Claude plugin in Anthropic's knowledge-work-plugins repository, lists its scope directly. It covers managing join/leave and participant state through Video SDK events, which addresses the list of who is in class. It also covers handling the camera, microphone, share, chat and command paths, along with raw data paths, which it marks as optional. Tomás can map the studio's attendance display to the event handling, map the controls and messages to the camera, microphone, share and chat paths, and leave raw data out unless the project calls for it.